Batch API requests are billed at 50% off the base price on Claude Platform. With Claude Fable 5.2, the discount covers both directions of a request, input tokens as well as output tokens. The model's base rates are $8 per million input tokens and $40 per million output tokens, so half price works out to $4 for input and $20 for output.